Cursor's Code with Claude session on cloud agents, "Giving coding agents their own computers: how Cursor built cloud agents," has a description that opens with the claim that local coding agents hit a ceiling. It names three limits. Local agents compete for the resources of the developer's machine, they can't verify their own work, and they bottleneck at one or two tasks at a time.